**Which side is already linked?**

*Got `user_profile_already_linked` from Claude linked billing. Is it always my profile that's taken?*

Despite the name, no. In Claude Platform OAuth linked billing (beta), the error has two causes, and the opening words of `error_description` reveal which applies. A connection here is the record tying a customer's Claude organization to one of your user profiles.

- `This organization already has an active connection`: the customer's organization is connected to your app through a different profile of yours.
- `This user profile already has an active connection`: the profile you sent is connected to some other organization.

Match on how the description starts, because the remedies differ. The first means looking for the other linked profile. The second means asking the customer whether they want to move organizations.